"Why can't I find the pallet-count plugin?" is the ticket that a grocery wholesaler's help-desk bot must diagnose. Its developer has the bot blame the security check whenever the result is anything other than a clean pass.

That rule is too strict for Claude Enterprise. With content scanning on (an organization setting in claude.ai), a version's `content_scan` in the Plugins API governs two things: whether members can get the plugin while that version is the one served to them, and what a request to make it the served version returns. A `status` of `completed` with `assessment` `pass` or `warn` withholds nothing and allows the request. The same holds for `content_scan: null`, meaning never scanned, such as a version stored before scanning was turned on.

In those cases the bot should check access next, because members still need the plugin to be available to them: `GET /v1/organizations/plugins/{plugin_id}/installation_settings`.